**`updateBatchInternalAccounts` for exchange accounts**

`updateBatchInternalAccounts` is the TRES MCP mutation with which the tres-wallets-upload skill, part of the TRES Finance plugin for Claude Code, creates exchange accounts. The skill tells Claude to process all queued accounts in a single batch call where possible. The response has two parts, `internalAccounts` and `validationResults`:

```graphql
mutation UpdateBatchInternalAccounts($internalAccounts: [InternalAccountInput]) {
  updateBatchInternalAccounts(internalAccounts: $internalAccounts) {
    internalAccounts {
      id
      name
      identifier
      parentPlatform
      status
    }
    validationResults {
      iaIdentifier
      validationResult {
        issueType
        errorMessage
      }
    }
  }
}
```